**Q: I skimmed the Zoom plugin's AI-powered Team Chat bot use case and assumed it's just a bot that answers questions in chat. Is that all it does?**

No, answering questions is one of four goals. The use case, "AI-Powered Team Chat Bot with LLM Integration" in the Zoom plugin of Anthropic's knowledge-work-plugins repository, sets out a chatbot that is meant to:

1. Respond to natural language queries.
2. Trigger Zoom Meeting creation.
3. Search and retrieve chat history.
4. Provide intelligent assistance across Zoom products.

So the intended bot takes actions as well as replying. A request such as `/bot schedule a team standup tomorrow at 10am for 30 minutes` is meant to produce a real meeting, and `/bot find messages about project alpha` is meant to search chat messages and display results with links.